**Deciding between run, refuse and approve**

Each tool-use event leaves a client with a choice: start its own tool, leave the call alone, or make an approval decision. In a Claude Managed Agents session created with async tools, which let the agent proceed while calls are open, one field on the event settles it. An approval decision is due on any tool-use event marked `ask`. For an `agent.custom_tool_use` event, the call to a tool that your code implements, `allow` is the go-ahead and `deny` means the tool must not run. The field that carries these values is `evaluated_permission`.